Noor administers Claude for two sister companies. Developers at both report that they can't hand coding jobs to Claude on remote machines, even though their seats include Claude Code. She checks the organization settings: one company has Zero Data Retention enabled, and the other uses customer-managed encryption keys (CMEK).

Those settings explain both reports. The developers are trying to use Claude Code cloud sessions, which run on cloud infrastructure. Organizations with Zero Data Retention enabled can't use cloud session features, including `/web-setup`, the terminal command that connects GitHub by sending a local `gh` CLI token to the user's Claude account. Organizations that use CMEK can't start cloud sessions either.

Noor tells both groups that the restriction comes from the organization's configuration. Claude Code sessions in a terminal, an IDE, or the Desktop app with **Local** selected run on the developer's machine and aren't cloud sessions.